**Q: I think one of Anthropic's bots is misbehaving on my company's website. Can I just report it from my personal email account?**

Use an address that includes the domain you're writing about instead. Anthropic accepts email from site owners who believe its bots (ClaudeBot, Claude-User or Claude-SearchBot) may be malfunctioning, and also from those who have further questions about them. It asks that the message come from an email address containing the domain in question, because reports are otherwise difficult to verify.

If the trouble is on example.com, for instance, send your report from an example.com address. For general background on how Anthropic handles data and what it commits to, its Help Center has more information.